`index`, a field of every `content_block_delta` event in a Claude Messages API stream, identifies the `content` block that the event's `delta` updates. It corresponds to the block's position in the final Message `content` array. This event updates a `text` block at index 0:

```sse
event: content_block_delta
data: {"type": "content_block_delta","index": 0,"delta": {"type": "text_delta", "text": "ello frien"}}
```

The `text_delta` value `"ello frien"` shows that a fragment can start partway through one word and stop partway through another.